A museum's web team is moving its collection-search server to a new address. Tomasz, the developer who looks after their Terraform configuration, wonders whether he can edit the address in the stored credential and keep the same record.

He cannot. In the Anthropic Terraform provider (public beta), the `anthropic_beta_vault_credential` resource stores a credential in a vault, and `auth.static_bearer.mcp_server_url` holds the URL of the MCP server that the credential authenticates against. The argument is a String marked Sensitive. It cannot be updated in place: when its value changes, Terraform replaces the resource, destroying the existing credential and re-creating it.

```terraform
static_bearer = {
  token_wo         = "bearer_exampletoken"
  token_wo_version = 1
  mcp_server_url   = "https://example-server.modelcontextprotocol.io/sse"
}
```

Tomasz should therefore plan the address change as a replacement of the credential. A token change behaves differently, since changing `token_wo_version` sends the token in place.